A website with outdated encryption can stop an R download that Claude Science, a beta feature of Claude, runs on a machine you connected yourself. The lasting fix belongs to the site's administrator, who needs to update that encryption. While you wait, there is a workaround: have Claude use the R package `curl` and give both `ssl_cipher_list` and `ssl_ec_curves` the value `"DEFAULT"`. The message in R that points to this problem is `SSL connect error`.